**What `external_storage_in_use` tells you**

`external_storage_in_use`, read from `error.details.error_code` after a failed delete in the Claude Admin API, means a workspace has used the bucket behind that External Storage. An External Storage is Anthropic's record of a customer-owned bucket in Enterprise Frontier Safeguards (beta). Detaching doesn't help, since the record's status remains `active` or `draining` even after the last detach. The next step is to contact your Anthropic account team.